**Finding remaining and expiring credit in Claude for Government**

An organization that wants to know how much of its Claude for Government credit is about to expire, and on what date, can look next to the credit balance on its **Billing** or **Analytics** page, where a note appears starting 30 days ahead of expiry. For the amount still available, the spend alert banner and email state credit remaining rather than credit consumed. Release 2026.11.10.1 introduced the note and reworded the alerts.